**Agents and sessions in Claude Managed Agents**

Managed Agents splits configuration from execution. An *agent* is a persisted, versioned object that holds a model, a system prompt and tools. A *session* is one stateful run of that agent inside an environment, the template from which its tool-execution container is provisioned. A session means nothing without an agent, so the order is fixed: the agent is created first, and the session points to it by ID. In the TypeScript SDK both calls sit under the `beta` namespace:

```ts
const agent = await client.beta.agents.create({
  name: "Coding Assistant",
  model: "claude-opus-5-6",
  system: "You are a helpful coding agent.",
  tools: [
    {
      type: "agent_toolset_20260401",
      default_config: { permission_policy: { type: "auto" } },
    },
  ],
});

const session = await client.beta.sessions.create({
  agent: agent.id,
  environment_id: environmentId,
  async_tools: { type: "enabled" },
  title: "Hello World Session",
});
```

The name, model, system prompt and tools all belong to the first call. Because the agent is reusable, many sessions can reference the same ID without repeating that configuration.

The second call is short. Only two of its parameters are required: `agent`, which may be a string or an object, and `environment_id`, a string. The example adds `async_tools` and `title`, which are optional, as are `resources`, `initial_events`, `vault_ids`, `budget` and `metadata`.

How the agent is referenced decides which version runs. A bare string such as `"agent_abc123"`, or `agent.id` above, is shorthand for the agent's latest version. The object form `{ type: "agent", id: agent.id, version: agent.version }` pins the session to one specific version.